# Four mistaken beliefs about linking cloud accounts to Anthropic

Organizations link an AWS account, Google Cloud project, or Azure subscription to their Anthropic organization so that approved programs can apply where they use Claude. These beliefs lead to the wrong link or to a missing one.

**"We linked AWS once, so all of our AWS accounts are covered."** A link applies to the platforms inside the specific account, project, or subscription that you linked. Any additional one where you start using Claude, and that needs the same programs, has to be linked as well. The default limit is 10 accounts on each cloud.

**"After linking, our program works everywhere that a link reaches."** Links reach five platforms: Claude in Microsoft Foundry, Claude Models on Google Cloud (Google managed), Claude Models on Google Cloud (Anthropic managed), Claude Platform on AWS, and Amazon Bedrock. A program works only on the platforms that offer it, and no link changes that. For the Cyber Verification Program, the Claude Help Center lists which platforms those are.

**"Every Amazon Bedrock link starts the same way."** Linking the AWS account is how an approved program comes to apply on Bedrock. Enterprise Frontier Safeguards (EFS) and zero data retention (ZDR) on Bedrock are the exception, because those links are started from AWS. For ZDR for your company's own use, ask your Anthropic account team how to start.

**"Anyone on Microsoft Foundry should link the Azure subscription."** An Azure subscription link covers a single platform, Claude in Microsoft Foundry. If your own customers use Claude through your product there, leave the subscription unlinked on your side. Your Anthropic account team links your Foundry organization instead.